Choosing a supplier stays with the buyer in the Claude for Manufacturing plugin, even though the plugin offers a recommendation. For the choice to be recorded, three things have to be true: the comparison was already on screen when the buyer stated it, the supplier named is one on that comparison, and the buyer gave a name for the record. The skill bound by this rule is `supplier-quote-request`, and the rule is written in the plugin's `approval-gates.md` file.